`tool_result` blocks in later prompt frames are normally where tool output reaches an Inference hooks AI security server (Claude Enterprise only). A tool call frame lists Claude's calls with their arguments and no results, and a result arrives only when it is sent back to Claude. Two exceptions affect coverage. Some results are replaced by a placeholder or left out. In Claude Code and Cowork, a result that arrives while Claude works on something else can come in a `text` block of a `user` message.